When a self-hosted worker claims work for a Claude Managed Agents session and then fails it, say on a memory-store mount error, no error event is emitted. The only visible sign is a session sitting `idle` with `stop_reason: requires_action`. Getting it moving again means putting the work back in line for the next worker claim, and the event that does so is `user.interrupt`. Outside this self-hosted failure case, interrupting an already-idle session is normally a no-op.